Marc DeSantis is the Senior Director responsible for World Wide Technology's AI Center of Excellence. In Anthropic's case study on WWT, which began using Claude in February 2026 and built an engineering summit around Claude Opus 4.5, he said that the coding tools engineers had tried before were falling short. Claude, by contrast, could work as an agent, carrying a coding task through many steps. "We can actually start to use agent coding, and not just line-by-line autocomplete," DeSantis explained.